**Directory listing format for memory `view`**

`view`, when a Claude API memory tool request points it at a directory, should return a header and then one line per entry, where `\t` stands for a tab character:

```text
Here're the files and directories up to 2 levels deep in {path}, excluding hidden items and node_modules:
{size}\t{path}
{size}\t{path}/{filename1}
{size}\t{path}/{filename2}
```

Sizes are human-readable, such as `5.5K` or `1.2M`. The listing stops at 2 levels deep and leaves out `node_modules` along with hidden items, which start with `.`. This format is the recommended one, and your handler may use other text.